# Worked example: slash commands in one Claude Code session

A developer has updated Claude Code, Anthropic's terminal coding tool, to version 2.1.199 and works through an afternoon of tasks. Each step touches a slash command that changed in a recent release.

She begins with a dashboard layout and invokes `/dataviz`. This skill arrived in 2.1.198. It provides design guidance for charts and dashboards and includes a runnable color-palette validator.

Her next task needs two skills together, so she stacks them at the start of one line in this form:

```
/skill-a /skill-b do XYZ
```

Before 2.1.199, only the first skill in such a line loaded. Now both `/skill-a` and `/skill-b` load, because that version loads all leading skills. The limit is 5.

She then wants a subagent, an agent that handles a delegated task, and looks for the `/agents` wizard. It is gone, having been removed in 2.1.198. She can ask Claude in plain language to create the subagent, or she can edit `.claude/agents/` herself. The same two options apply later when she needs to manage it.

At the end she runs the `/code-review` workflow on her changes. Version 2.1.196 merged five of its cleanup finders into a single one. According to the changelog, the merge cut token usage by roughly 25%.